**Q: Can I spend my Anthropic researcher credits on training a customized version of Claude with my own data?**

No. According to the FAQ for Anthropic's External Researcher Access Program, Anthropic does not currently provide finetuning access via an API. The same FAQ says that finetuning access to Claude models is in preview mode via AWS Bedrock, and that it isn't covered by the program. The AWS announcement it links to is at https://aws.amazon.com/about-aws/whats-new/2024/07/fine-tuning-anthropics-claude-3-haiku-bedrock-preview/. The program's free credits, granted to researchers working on high-priority AI safety and alignment topics, are for API use of Anthropic's standard model suite, so finetuning has to be arranged outside the program.